**Decision guide: getting a long response from Claude**

Three approaches deal with output that may exceed `max_tokens`, the per-request cap on response length in the Claude API. The right one depends first on whether the model is current or legacy. Claude Opus 5.5, Claude Sonnet 5.5, Claude Fable 5.1 and Claude Haiku 5.5 are current. Claude Haiku 4.5, with model ID `claude-haiku-4-5`, is legacy.

**You use a current model and expect a long answer.** Raise `max_tokens`. Current models take much larger values, as high as 128K output tokens, so one request usually holds the whole response and you need no continuation technique.

**You use a current model and the response was still cut off.** Send a new user turn asking Claude to resume, for example "Continue exactly where you left off." Do not end the request with an assistant message containing the partial text, because current models refuse that with a 400 error.

**You use the legacy Claude Haiku 4.5.** Prefill continuation is available here. You supply the content of the previous, truncated message as the final assistant message, and the model continues it, which yields a total response longer than a single request's limit. The Claude Cookbook notebook "Sampling responses from Claude beyond the max tokens limit" (May 8, 2024) illustrates this method and picks `claude-haiku-4-5` because no other model accepts it.